The handler for a bicycle workshop's repair-ticket bot takes the first tool request in each reply, looks inside it for the word naming the action, and runs it. That design fits the earlier computer use tool on the Claude API, whose calls had `"name": "computer"` and `"action": "left_click"` within `input`. With `computer_toolset_20260801`, the same click arrives like this:

```json
{
  "type": "tool_use",
  "id": "toolu_01A9r5kQm2LxWc7vT3nZ4bJs",
  "name": "left_click",
  "toolset_name": "computer",
  "input": { "coordinate": [500, 300] }
}
```

Both of the bot's habits need changing. `input.action` is gone, so the handler chooses what to run from `name` together with `toolset_name`. The remaining input fields, such as `coordinate`, are as before. Claude also often sends several calls in one turn, so the loop has to go through every `tool_use` block in the response instead of stopping after the first.